An advisor model consultation keeps the consulting thread in the `running` status in Claude Managed Agents (beta). While the thread consults the advisor, a message can wait for the advice. Async tools don't apply to the advisor's own thread, even in a session that has them. The same exclusion covers the thread of an outcome evaluation.